A possibly exposed key rules out one of the two ways to restore service on a Claude Enterprise MCP tunnel install whose certificate authority (CA) was revoked. An Owner must never put such a CA back, which leaves replacement by the engineer who runs the tunnel stack. Until the CA is either re-added or replaced, requests on each install still using it fail, starting the moment the CA is revoked.